Authenticating Claude Code with an API key, or with a long-lived token from `claude setup-token`, puts browser automation through the Claude in Chrome extension out of reach, since neither setup is supported. To have Claude Code work in the browser, you need a plan directly from Anthropic, which means Pro, Max, Ultra, Team, or Enterprise. You also have to sign in to Claude Code by running `/login`.